`createMcpExpressApp()`, exported by `@modelcontextprotocol/express` in the Model Context Protocol (MCP) TypeScript SDK v2, creates the Express app for a Streamable HTTP server. It installs `express.json()` and, on localhost binds, validates the `Host` and `Origin` headers, which blocks DNS rebinding attacks. A server that binds all interfaces has to name the hosts it serves through the `allowedHosts` option:

```typescript
const app = createMcpExpressApp({ host: "0.0.0.0", allowedHosts: ["mcp.example.com"] });
```